A colleague's Python prototype for a library reference desk sends only the patron's newest question each turn. Porting it to the production Ruby service stalls, because the installed SDK has no matching method.

The prototype uses message threads, a Messages API beta (header `message-threads-2026-08-12`) that keeps a conversation on the server for a short time. The thread helper, the `thread` request parameter and the tool runner's `thread` option appear only from these Anthropic SDK releases onward:

| SDK | Minimum release |
| --- | --- |
| Python `anthropic` | 2.2.0 |
| TypeScript `@anthropic-ai/sdk` | 1.2.0 |
| Go `github.com/anthropics/anthropic-sdk-go/v2` | v2.2.0 |
| Java | 3.2.0 |
| C# `Anthropic` | 13.2.0 |
| PHP | 1.2.0 |
| Ruby | 2.2.0 |

The Ruby service needs 2.2.0 or later. It can then call `client.beta.messages.thread(...)` and send turns with `thread.send_message({...})`.